Customer source code never leaves the vendor's isolated environment: this is the claim attached to a Claude Marketplace offering in which Mythos hunts for vulnerabilities in a customer's application. Every run gets its own microVM sandbox, with no credentials inside, no network egress, and full audit logging. The sandbox is built from source on Chainguard OS, and the company making these statements about its harness is Chainguard.